**Q: Our shop's app pastes the old returns policy and the new one into a prompt, back to back, and asks Claude to summarize the new one for the help center. One says 30 days and the other says 45. Surely Claude can work out which is current?**

It can't, because nothing in that prompt says which policy is new. Claude might summarize both to be safe, and customers visiting your help center would then see two different deadlines for returning an item.

Label the two texts with XML tags, which are names in angle brackets placed around each part. In your Claude Platform app, wrap the old text in `<old_policy>` and `</old_policy>`, and the new text in `<new_policy>` and `</new_policy>`. The tags tell Claude which policy is new, so it can summarize the right one.